# Decision Guide: Choosing an Experiment for the Account Intelligence Agent

The Account Intelligence breakout in Anthropic's agent-sdk-workshop repository (anthropics/agent-sdk-workshop) builds an agent that briefs a salesperson before a renewal call, using mock accounts. Its suggested experiments fall into two groups, component selection and system prompt tuning. Pick one by the question you want answered.

**Are the briefing's claims accurate?** Add the `verifier` sub-agent, a helper agent that works under the main one. Have it fact-check claims against the interaction history before they enter the briefing, then see whether it catches anything the main agent got wrong.

**How much do the playbooks contribute?** Remove `knowledge`. The agent then has no way to check the sales playbooks. Watch account A-2201 (Pelledryn Data Sciences): either the agent still spots its risk signal, or it just reads usage numbers back to you.

**How much evidence should a risk need?** Tune the evidence threshold in the system prompt by comparing "Flag any risk signal" with "only flag risks with multiple confirming data points."

**Does an explicit instruction to use the playbook help?** Test playbook adherence by adding "Always check the churn-signals KB before assessing health," where KB means the knowledge base of sales playbooks.

**Does a fixed format matter?** The starting prompt includes a HEALTH/SIGNALS/RISKS/PLAY output template. Take it out and judge whether the output gets muddier.

| Question | Change | Group |
|---|---|---|
| Accuracy of claims | Add `verifier` | Component |
| Value of playbooks | Remove `knowledge` | Component |
| Evidence needed | Change the threshold wording | Prompt |
| Playbook use | Add the KB instruction | Prompt |
| Clarity of output | Remove the template | Prompt |

The three prompt experiments begin from the starting system prompt, which already tells the agent, "don't just summarize the data, interpret it."